**Does a short time limit on the SSH host protect the credential there?**

*We set a 60-minute no-connection limit on our Linux host for Claude Desktop remote sessions. I figure any token Desktop passed to the host is useless an hour after people disconnect. Correct?*

No. The no-connection time limit stops Claude Desktop's remote server and its Claude Code engines after a period with no connection, but it isn't a security boundary. A program that runs under the SSH user's account can outlast it. A credential copied from the host also keeps working after the engine ends, until it expires or you revoke it at your provider or gateway.

To bound how long the credential on the host is useful, choose a credential that expires.